**Q: How do I make citations checkable by the Outcomes grader in Claude Managed Agents? A list of links seems too easy to fake.**

Have the writer agent attach an exact quote to each link. The Claude Cookbook Outcomes guide (May 3, 2026), which uses the Managed Agents beta, caps the writer at six sources in its system prompt and requires a short verbatim quote for each, in this format:

```
[n] "verbatim quote from the page, 25 words or fewer" - Title - URL
```

That gives the grader, the separate agent that checks the brief against a rubric, something concrete to test. It can fetch every cited URL, search the page for the quoted string, and check that the quote supports the claim.